Kenji maintains the internal help-desk agent at a university. It routes questions to specialist agents, and he wants Claude Code to examine his own repository and help him consolidate them.

Anthropic's single agent loop kit packages that process as a skill, which he copies into his agent's repository:

```bash
git clone https://github.com/anthropics/single-agent-loop-kit
cp -r single-agent-loop-kit/skill <your repo>/.claude/skills/single-agent-loop
```

Here `<your repo>` stands for the path to his agent repository. The kit's folder is called `skill`, and the copy is named `single-agent-loop` under `.claude/skills/`.

Kenji then opens Claude Code in the agent repository and says: `Run the single-agent-loop skill.` The skill begins with an audit and stops to show him a verdict for each subagent: fold, merge, call as a tool, or keep. He can correct anything it got wrong before the changes begin.